A research agent makes dozens of Claude API calls per task, adding a tool result to its history each time. The developer notices that request sizes climb with every step, because each call re-sends everything that came before.

A message thread fits this pattern. Used through the `thread` field of a request, it lets each call after a conversation's first send only its new messages instead of the whole conversation. It suits many calls over one growing, append-only history, where gaps between calls are shorter than a thread lasts. It cannot speed up a one-call task or code that rebuilds history.

The developer should look up the exact request shape rather than guess at `thread`. An SDK helper or tool runner can add `thread` itself, so a request should be inspected as sent. A thread holds part of the request fixed, which clashes with mid-conversation edits to `system` or `tools`.